**We run Claude on Vertex AI. A colleague says the 1M context window for Sonnet 4 skipped us and only went to the Claude API and Bedrock. Is that right?**

It was right for two weeks. When Anthropic launched beta support for a 1M token context window in Claude Sonnet 4 on August 12, 2025, the platforms were the Claude API and Amazon Bedrock. Vertex AI was added on August 26, 2025, when the 1M token context window became available there.

A second change landed on August 26, 2025: Anthropic increased the rate limits on the 1M token context window for Claude Sonnet 4. That increase was announced for the Claude API specifically. Your colleague probably remembers the August 12 launch and missed the Vertex AI follow-up.